Before a training session, an operations lead at a hotel group wants to be sure that all eight attendees will be able to ask Claude about occupancy figures held in Sisense. She needs a checklist of what each person must have in place.

For Sisense MCP, the connector that links Claude to an organization's Sisense analytics, the listing names what is needed before connecting. Each user needs a Sisense account. That account has to be on an instance where Sisense Intelligence (Cloud-Linked Features) is enabled. The user also needs access to the data they want to ask about.

The access requirement follows from how the connector runs: every request is made as the signed-in Sisense user, with existing permissions unchanged. An attendee who has no access to the occupancy data in Sisense should have that sorted out before the session.